**When the server can no longer pick up a threaded conversation**

An agent that uses message threads, a beta feature of the Claude Messages API, leaves its history on the server for a short time and sends later turns with a field like this one:

```json
"thread": {"type": "continue", "previous_message_id": "<previous id>"}
```

Sometimes the API is unable to carry on from that response. The client recovers by replaying, which means putting the whole conversation into a fresh create request. The signal to do so is an HTTP 404 response whose `error_code` is `thread_not_found`.